**Q: Superhuman Mail plugin for Claude: which tools handle the calendar, and which check whether an email was opened?**

For the calendar, the Superhuman Mail plugin's tools include `create_or_update_event` and `get_availability`. For read statuses, which concern whether recipients have opened an email, they include `get_read_statuses` and `get_read_status_feed`. All four appear among the 24 tools named on the plugin's Claude marketplace listing.

Scheduling events and checking Read Statuses are both actions that the listing says users can take from Claude. Its example request for read statuses is "who hasn’t opened the exec dinner invite yet?", and Google Calendar is named along with Gmail and Outlook as a service that Superhuman Mail workflows can span.